**Models API in brief**

With the Models API, software built on the Claude API can ask about a Claude model and learn two kinds of information: its limits and its capabilities. This applies to models such as Claude Opus 5.6, whose model ID on the Claude API is `claude-opus-5-6`. The reference for the list endpoint is at https://platform.claude.com/docs/en/api/models/list, and it shows how to run the query from code.